**How is `safeguards_storage` spelled in Java, PHP, C# and Go, and when do I clear it?**

*We maintain Claude Admin API clients in several languages for Enterprise Frontier Safeguards (beta). A partly saved workspace request came back with a message about setting the field to `none`.*

When the response says some changes might have been saved and others not, and its message says to set `safeguards_storage` to `none` first, make that change before anything else. Then send your original request again; changes already saved aren't repeated. The spelling depends on the language:

| Language | Field |
| --- | --- |
| Java, PHP | `safeguardsStorage` |
| C#, Go | `SafeguardsStorage` |

The step applies when the message asks for it, so read the message on each partial save.